Need an agent to work on a PowerPoint deck or a PDF without writing any expertise files yourself? In Claude Managed Agents (beta), nothing has to be authored or uploaded for that, because the workspace already contains the relevant skills. Attach `pptx` for the deck or `pdf` for the PDF; `xlsx` and `docx` do the same for Excel and Word. These four are the pre-built Anthropic skills, as opposed to custom skills that you write and upload.